A university lab is about to annotate a very large collection of historical newspapers with the Claude API. The research engineer has written a budget in which the per-token price drops automatically once usage passes some threshold.

That drop should not be assumed. Standard Claude API usage tiers pay the published model prices. Volume discounts might be available for high-volume users, but they are negotiated case by case. Academic and research discounts might also be available, which makes it worth asking, though neither kind is guaranteed.

Enterprise customers with specific needs can discuss custom rate limits, volume discounts, dedicated support and custom terms. To open that conversation, email sales@anthropic.com or contact sales from the Claude Console. Until something is agreed, the lab's budget should use published prices.